A developer who wants an MCP server, Skill folder, plugin, or app listed in a directory, repository, surface, or similar offering run by Anthropic takes on a set of commitments by submitting it. The same holds for any other software, container, or data. Those commitments are set out in the Anthropic Software Directory Terms, where the submitted item is "Software" and the listing venues are "Directories." Their prior version went by the name Anthropic MCP Directory Terms and Conditions.